A warehouse scheduling specialist knows exactly why shift handovers go wrong, but her request for a fix has sat in the developers' queue for months. Anthropic's 2026 Agentic Coding Trends Report predicts a different path for people like her. It says hands-on domain experts who understand problems deeply will gain confidence in using agents to initiate solutions themselves. This removes the bottleneck of filing a ticket and then waiting for development teams. A related prediction is that productivity gains will extend across entire organizations, in three ways: problems not worth engineering time get solved, experimental workflows become trivial to attempt, and manual processes get automated. Her handover problem fits the first of these. Both statements are forecasts for 2026 under Trend 7 of the report.